A graduate student building a searchable archive of lab protocols has 600 text passages and a loop that converts them to vectors one call at a time. He wonders how a working example groups them.

The Claude Cookbook guide on contextual retrieval (Python, published September 13, 2024) shows a batched approach in its `ContextualVectorDB` class. Embeddings, the numeric vectors used for similarity search, come from Voyage AI and its `voyage-2` model. Texts are sent 128 at a time, and the per-batch results are flattened into a single list:

```python
def _embed_and_store(self, texts: list[str], data: list[dict[str, Any]]):
    batch_size = 128
    result = [
        self.voyage_client.embed(texts[i : i + batch_size], model="voyage-2").embeddings
        for i in range(0, len(texts), batch_size)
    ]
    self.embeddings = [embedding for batch in result for embedding in batch]
    self.metadata = data
```

Here `self.voyage_client` is a `voyageai.Client`. His 600 passages would need five calls.